Which IAM permission lets a principal open a thread's stream on Claude Platform on AWS? The route is `GET /v1/sessions/{id}/threads/{id}/stream`, and it follows the rule for every read under a Claude Managed Agents session. That rule also covers a thread's events (`/threads/{id}/events`), the thread list and a single thread (`/threads`, `/threads/{id}`), the session's resources (`/resources`, `/resources/{id}`), and the session's events and event stream (`/events`, `/events/stream`). All of them appear in CloudTrail as Data events, and all are authorized by a single action in the `aws-external-anthropic` namespace: `GetSession`.